**Questions and answers: reconciling the Activity Feed with Claude Tag's stored state**

**Who can make these API requests?**
Only Claude Enterprise organizations can use the Claude Tag API. It is in beta, under the beta header `experimental-claude-tag-2026-10-21`.

**My request returned a channel setup error. Why do I see setup events?**
The request set the Slack channel up first. Any request that does so records both `ccr_agent_created` and `ccr_agent_slack_binding_created`, including one that goes on to return a channel setup error.

**Adding a credential to a Claude Tag Bundle returned `503`, yet events exist. Was it saved?**
The events don't settle that. After a `503`, credential and domain entry requests can record events although nothing was stored. Read the Bundle's credential list or domain entries to find out.

**Do repository and plugin requests behave the same way after a `503`?**
They fail to match differently. A repository request can leave an event whose list of repository changes is empty, and a plugin request might leave no event at all. The Bundle's repository lists and plugin list show what was stored.

**A rule event doesn't name a credential. How do I connect it to one?**
Rule events cover domain entries and the hosts and paths that get a credential. Search for the `ccr_agent_proxy_rule_created` event sharing its `rule_id`, if one was recorded, and read `injected_credential_id`.

**Could that credential's ID have changed since?**
Yes. Look for a later `ccr_agent_proxy_credential_rotated` event, which marks a secret replaced outside the API, with that ID in `previous_credential_id`. The new `id` is in the same event's `credential_id`.